`CLAUDE.local.md` at the workspace root is where Claude for Manufacturing skills running in Claude Code write the open-work blocks when there are no artifact tools or a call to them is refused. The accompanying files go to `plant-setup/open-work/` beside the task, and the skill says once that they last only as long as that folder. If the workspace is a git repository and `CLAUDE.local.md` is not ignored, the skill adds it to `.gitignore` and says so. The data never goes in the export folder, a shared or synced folder, or a file a repository commits.